An application sending many Zoom API requests can cap concurrency and space out calls by routing them through a queue. Each request is wrapped in a function and submitted with `queue.add`:

```javascript
const queue = new RateLimitedQueue(10, 100);  // 10 concurrent, 100ms min delay

const results = await Promise.all([
  queue.add(() => fetch('/api/users/1')),
  queue.add(() => fetch('/api/users/2')),
  queue.add(() => fetch('/api/users/3')),
  // ... more requests
]);
```

The arguments match the constructor defaults: `maxConcurrent` of 10, the most that may run at once, and `minDelayMs` of 100, the pause after a request completes before the next one is pulled. The class is `RateLimitedQueue`, from the rate-limits reference in the Zoom plugin of Anthropic's knowledge-work-plugins repository.